**Requested a CSV export button. Claude Opus 4.6 delivered a pluggable exporter "for future formats." Which instructions rein that in?**

Use the scope and abstraction rules from Anthropic's sample prompt for minimizing overengineering, a tendency of Claude Opus 4.5 and Claude Opus 4.6:

```text
- Scope: Don't add features, refactor code, or make "improvements" beyond what was
asked. A bug fix doesn't need surrounding code cleaned up. A simple feature doesn't need
extra configurability.

- Abstractions: Don't create helpers, utilities, or abstractions for one-time
operations. Don't design for hypothetical future requirements. The right amount of
complexity is the minimum needed for the current task.
```

Your exporter breaks both rules. It adds configurability to a simple feature, and it designs for formats that are only hypothetical. The same lines also exclude unrequested refactors, cleanup around a bug fix, and utilities written for something done once.